**Who can still create or edit Claude Tag Bundles in claude.ai after we enable read-only mode?**

Organization owners and Claude Tag admins can do both: create a Bundle and change what it holds, including its instructions, repositories, plugins, credentials, and domains. Some other people can make limited changes. For a channel's own Bundle, people who can edit the channel can also change the contents.

As a result, read-only mode doesn't fully lock the access that Bundles give. An admin who adds a domain to a Bundle, for example, can affect what Claude can use in a channel. The mode is part of the Claude Tag API, which is in beta and open to Claude Enterprise organizations only.